"Adaptive (always on)" is the thinking label for Claude Sonnet 5.6, Claude Opus 5.5, Claude Opus 5.6 and Claude Fable 5.2, where adaptive means that the model decides how much to think. One current model carries the shorter label "Adaptive" with no "always on" qualifier. That model has a reliable knowledge cutoff of June 2026, the same as Claude Fable 5.2 and earlier than the October 2026 cutoff of Claude Sonnet 5.6. It is Claude Haiku 5.5.